# Decision Guide: Does a Cron String Fit a Managed Agents Deployment Schedule?

The Anthropic Terraform provider (public beta) exposes a deployment's recurring schedule through the `anthropic_beta_deployment` data source. A deployment is a configured instance of an agent in Claude Managed Agents. Under `schedule` sits a `cron` object, and its read-only attributes are `expression`, `timezone`, `last_run_at` and `upcoming_runs_at`. The questions below test a cron string against the documented format of `expression`.

**Does it have five fields?** The format is 5-field POSIX cron: minute, hour, day-of-month, month, day-of-week. A string with a seconds field or a year field uses extended cron syntax, which is not supported.

**Does it contain L, W, # or ?** These special characters also belong to extended syntax, and none of them is supported.

**Is it a shortcut?** Predefined shortcuts such as @daily are not supported either, so the schedule has to be written out as five fields.

**How does it name Sunday?** Either 0 or 7 works, since day-of-week spans 0-7 and both ends mean Sunday.

**Does the plan depend on an exact start moment?** According to the data source's documentation, each fire is shifted by a small per-schedule jitter. A run starts at the time shown in `upcoming_runs_at` or shortly afterwards.

| Candidate | Result |
|---|---|
| `0 9 * * 1-5` | Fits; weekdays at 9am |
| `@daily` | Predefined shortcut, not supported |
| A string with a seconds or year field | Extended syntax, not supported |
| A string using `L`, `W`, `#` or `?` | Extended syntax, not supported |